`examples/support-desk` is the runnable example inside Anthropic's single agent loop kit. It is a small support agent with a router and six subagents, built so that each subagent has a known right answer. The folder holds the before version in `app/` and the after version in `single_loop/`. By following `examples/support-desk/RUNBOOK.md`, a user can watch Claude Code audit the system, fold one subagent and print the before and after numbers.